**What testing did Wonda go through at Wondr Health?**

Three kinds. First, internal Wondr Health employees adopted personas and put 700+ questions through Wonda, the company's Claude-powered AI coach. Those questions covered onboarding workflows, escalations to humans, and specific questions about Wondr's content. Second, automated evaluators assessed the coach's responses, running verbosity checks and content accuracy scoring. Third, there were two rounds of scored human evaluation. The 700+ questions came from Wondr's own team and were asked before any real participant in the weight management program met the coach.